**The `Prompt` type in MCP 2026-07-28**

`Prompt` describes a prompt or prompt template that a server offers, according to version 2026-07-28 of the Model Context Protocol (MCP) specification. The string `name` is its only required field. The optional fields are `title`; `description`, which says what the prompt provides; `arguments`, an array of `PromptArgument` used for templating the prompt; `icons`, an array of `Icon`; and `_meta`, a `MetaObject`.

```ts
interface Prompt {
  icons?: Icon[];
  name: string;
  title?: string;
  description?: string;
  arguments?: PromptArgument[];
  _meta?: MetaObject;
}
```